Claude clicks an export button, then calls `read_page`, then `screenshot`, and the file lands during that last call. With the Claude API's browser use tool (`browser_toolset_20260801`), the click's result reports `download_started` and the screenshot's result reports `download_completed`, each in the `state_changes` list of a `browser_state` block. Downloads run asynchronously and can span several results, so something has to show that both entries describe one file. That link is the `download_id`, a non-empty string such as `"dl-1"` that the application assigns and reuses.